Ten separate questions about one user manual can share a single uploaded copy, with each Claude request naming it by `file_id`. If a skill or the code execution tool then creates a file, such as a spreadsheet, the application can download that file as well. Upload for reuse and download of created files are both functions of the Files API on Claude Platform.